# Design note: a session status header built on the Claude Agent SDK for TypeScript

**Goal.** Show a user the state of a session from typed fields in the message stream. Most of the data comes from the init message, the `system`/`init` message typed as `SDKSystemMessage`.

**Effort.** Version 0.3.234 gave this message an optional `effort` field holding the session's applied effort level, or `null` when none is sent. The field is set on Remote Control bridge init frames. The header therefore handles three cases: a level, `null`, and an absent field.

**Credential source.** The `ApiKeySource` type was updated in 0.3.234 to include what `system/init` really reports. The header needs labels for `ANTHROPIC_API_KEY`, `apiKeyHelper`, `/login managed key` and `none`.

**Command menu.** Version 0.3.229 added `terminal_slash_commands` to the init message. Remote Control clients use it to hide commands that are oriented to a terminal.

**Fast mode.** When fast mode is off, the header explains why using `fast_mode_disabled_reason`. Version 0.3.219 added that field to init messages and also to result messages, so the header reads it from both.

**Context usage.** This item does not come from init. Version 0.3.232 attached a structured `context_usage` payload, typed `SDKContextUsage`, to `/context` result messages. The context-usage card renders from that payload, and the markdown table is not parsed.

**Minimum version.** The design requires 0.3.234, the newest release among these five changes.